The figures block is a required output of the breakdown-diagnosis skill in the Claude for Manufacturing plugin whenever the output states a count, a duration, a ratio or an absence. Every record count, every "N of M notes were usable" and every "no history found" is listed in it together with the query behind it, and the prose quotes the block. When a document search turns up nothing, the skill has Claude report "not found by search," never "does not exist."